To supply your own HTTP client for Claude API streams in the Anthropic PHP SDK, first construct a PSR-18 client that returns the response body incrementally. A Guzzle instance created with the `stream` setting turned on qualifies. Next, pass that object to `new Client(...)` through the request options built by `Anthropic\RequestOptions::with()`, under the name `streamingTransporter`.

```php
use Anthropic\RequestOptions;
use GuzzleHttp\Client as GuzzleClient;

$myStreamingClient = new GuzzleClient(['stream' => true]);
$client = new Client(requestOptions: RequestOptions::with(streamingTransporter: $myStreamingClient));
```